`MessageCountTokensParams` describes the input whose tokens the Claude API should count when using the C# SDK. It names a `Model` and holds the `Messages`. Passing it to `client.Messages.CountTokens` and awaiting the call yields a `MessageTokensCount`, whose `InputTokens` property is the count as a `long`.

```csharp
MessageTokensCount result = await client.Messages.CountTokens(new MessageCountTokensParams {
    Model = "claude-opus-5-6",
    Messages = [new UserMessageParam { Content = "Hello" }],
});
long tokens = result.InputTokens;
```